Key settings come first, then a name, then permissions and the policy, when a key for Claude's customer-managed encryption keys (CMEK) is built in the AWS KMS console. The settings are Symmetric, Encrypt and decrypt, and, under Advanced options, KMS as key material origin and Single-Region key. The name is an alias, for example `anthropic-cmek`. The screens, in order, are Configure key, Add labels, Define key administrative permissions, Define key usage permissions, Edit key policy and Review, and together they form the Create key wizard.